**`clientId`, `issuer`, `authorizationUrl` and `tokenUrl` in `inferenceGatewayOidc`**

`clientId` is the required attribute of `inferenceGatewayOidc`, the deprecated but working identity provider object for gateway sign-in in Claude Desktop on third-party (3P). It holds the OAuth client ID of the desktop app registration, a public client with PKCE. Alongside it, set the HTTPS `issuer`, or set the HTTPS `authorizationUrl` and `tokenUrl` instead. For `issuer`, enter the discovery URL without `/.well-known/openid-configuration`, and end it with a slash if the discovery document's `issuer` value ends with one.